**Q: I set the environment variables for Google Cloud's Agent Platform. How can I tell whether Claude Code actually picked them up?**

Launch Claude Code and run `/status`. A working setup has an `API provider` line reading `Google Vertex AI` (Agent Platform was formerly named Vertex AI). The `GCP project` line gives your project ID, `Default region` gives your region, and `Model` gives the resolved model.

No provider line at all means that the variables aren't reaching the `claude` process. Check that they're exported in the same shell that you launched `claude` from, or put them in the `env` block of your settings file, such as `~/.claude/settings.json`:

```json
{
  "env": {
    "CLAUDE_CODE_USE_VERTEX": "1",
    "CLOUD_ML_REGION": "global",
    "ANTHROPIC_VERTEX_PROJECT_ID": "your-project-id"
  }
}
```